Dae-ho likes the list of past conversations in Claude Code Desktop and wants something similar in the IDE extension that his startup sells to firmware engineers. He assumes that such a sidebar depends on machinery he cannot reach.

The building blocks are open to him. The Claude Agent SDK writes each conversation to a JSONL transcript on disk, and its session management functions list, read, rename, tag and fork those stored sessions. A session browser built on them follows the same pattern as the session sidebar in Claude Code Desktop and the VS Code extension. The same primitives work for any UI placed on top of the Agent SDK, whether a desktop app, an IDE extension or an internal chatbot.

In Python, Dae-ho installs `claude-agent-sdk` v0.1.51 or later, fills the sidebar with `list_sessions()`, and loads a clicked conversation with `get_session_messages()`.